**How to handle a nonconformance once parts turn up at a customer**

The `ncr-writeup` skill in Claude for Manufacturing writes the nonconformance report (NCR) and plans containment, which means establishing where every suspect part physically is. When containment reaches a customer, the skill follows these steps.

**Stamp the time at once.** Put `escape_detected_at` on the NCR when containment first places parts at or past a customer. This is a different moment from `found_at`, and it cannot be reconstructed later. It starts the escape-to-RFQ window, which ends when a request for quotation is issued.

**Treat each customer separately.** If parts shipped to multiple customers, prepare separate containment and a separate notification for every one of them, and never merge them. A person sends each notification.

**Keep one part's defects together.** Several defects on one part belong in one NCR as multiple findings, unless the customer's template requires otherwise.

**Hand the NCR on.** The skill is step 1 of Chain 2, inspection to CAPA (corrective and preventive action), where it feeds `root-cause-capa`. It is also step 1 of Chain 5, supplier escape to alternate source, which runs on through `root-cause-capa` into sourcing where the cause traces to purchased material. In that case `root-cause-capa` carries the `escape_detected_at` stamp forward onto the supplier-caused flag.

**Know which clocks apply.** The skill is measured on nonconformance closure time and on escape response time, which runs from detection until the customer is notified.